The operations director of a small legal aid nonprofit runs her office on Slack, Asana and Google Workspace, and she doubts that Claude links to anything outside big-firm software. Anthropic's legal industry guide shows otherwise in its list of connectors, which give Claude access to specific data sources. Under productivity and collaboration it names Asana, Google Workspace, Microsoft 365, SharePoint and Slack, so all three of her tools are there. A public service category lists Free Law Project, Courtroom5, Descrybe and Boardwise. A further category, for legal AI assistants, skills and expert network, includes Harvey, Legora, LawVu and SolveAI. The guide counts all of these among the connectors most relevant to legal organizations.